Graphite's Claude-powered code reviewer made the pull request feedback loop 40x faster, Anthropic's Graphite case study reported. The time to get feedback on a pull request, meaning a proposed code change, dropped from 1 hour to 90 seconds. The same case study reported that the reviewer supported hundreds of thousands of pull requests across Graphite's customer base.